**Failure handling and files that produce no Inference hooks frame**

**Failure handling** is the Inference hooks setting that decides a file when Anthropic has to send its content and can't read it. In that case no file frame, the upload request for the AI security server, is sent. Other files skip the server too. Anthropic can refuse a file without a frame, for example one over the organization's size limit. It can also let a file proceed with no frame, for example one that a file check doesn't cover. Inference hooks are limited to Claude Enterprise organizations, and file checks are in beta.